**Q: We keep our Enterprise Frontier Safeguards data in our own S3 bucket and want a new one. Can I just edit the bucket in my existing CloudFormation stack and redeploy?**

No. With customer-owned storage for Enterprise Frontier Safeguards (EFS, in beta), updating the existing stack to point at a different bucket cuts Anthropic off from the old bucket while that bucket still holds your data.

The first step of a move is to create and connect the new Amazon S3 bucket as a separate deployment. If you use CloudFormation, give it a stack of its own. If you use Terraform, give it a folder of its own. Leave the old deployment in place, and switch your workspaces over once the new bucket is connected.